Marcus, an IT administrator at a game studio, has a list of workload identity federation rules to switch off for an old prototype workspace. Before scripting the whole batch, he wants to know whether his `org:admin` OAuth token can handle all of them.

The answer depends on each rule's `oauth_scope` value. The Claude API's beta Remove Federation Rule Workspace endpoint, `DELETE /v1/organizations/federation_rules/{federation_rule_id}/workspaces/{workspace_id}`, disables a rule for one workspace. When called with an OAuth token, it can manage rules whose `oauth_scope` is `workspace:developer` or `workspace:inference`. For rules with any other scope, a Console session may be needed.

Marcus therefore sorts his list in two. Rules scoped `workspace:developer` or `workspace:inference` go into the script, and he sets the rest aside in case they require the Console. Switching to an Admin API key is no way around this, since the endpoint does not accept one.